Cover letters in a Ruby job-application helper are long, and its developer wants the app to react while Claude is still writing instead of after the complete reply has arrived.

The Anthropic Ruby SDK supports this with `anthropic.messages.stream`, which streams the response using Server-Sent Events (SSE), a way for the server to send a reply as a series of events. The method is called with `max_tokens`, `messages` and `model`, just as `anthropic.messages.create` is, so the existing arguments carry over. Calling `each` on the returned object loops over what is streamed, and printing `type` shows what kind of item each one is.

```ruby
anthropic = Anthropic::Client.new
stream = anthropic.messages.stream(
  max_tokens: 1024,
  messages: [{role: "user", content: "Draft a cover letter for a florist job."}],
  model: Anthropic::Model::CLAUDE_OPUS_5_6
)

stream.each { |message| puts(message.type) }
```